A regional director wants one AI tool rolled out across offices in several countries. Triage has shown that the regimes in the company's profile treat it differently, and he suggests to the general counsel that they follow the most lenient one.

The use-case-triage skill in Anthropic's claude-for-legal ai-governance-legal plugin rules that out. It states: "A use case that crosses jurisdictions gets the strictest applicable treatment, not the most convenient one."

To get there, Claude asks who is affected and where those people are, checks the proposal against every regime in the practice profile's `## Regulatory footprint` (the list of regimes configured for the company), and flags the conflicts. If deployment touches a jurisdiction outside that footprint, the skill says to surface it and re-triage rather than extend by analogy. The result is a draft for an attorney to review and decide.